**Is `reports/2025-06-01T10:30.txt` an acceptable name for an upload?**

*I'd like to preserve folder paths and timestamps when sending files to the Claude Files API.*

It isn't, because both the `/` and the `:` are forbidden, and the upload would fail with a 400 invalid file name error. A name must be between 1 and 255 characters long and cannot include `<`, `>`, `:`, `"`, `|`, `?`, `*`, `\`, `/`, or Unicode characters 0–31.

Something like `reports_2025-06-01T10-30.txt` satisfies the rules. Settle on the name before uploading, since files cannot be renamed afterward, and check the length if you build names from long paths.